Real-time typing can be simulated in the chat window of a Claude support chatbot by showing every chunk of text at the moment it arrives. For that to work, the front end must be prepared to handle a reply that comes in as a series of text chunks. The streamed responses that the front end displays this way are supported by the Anthropic Streaming API.